Timeouts become a risk when a Claude API request asks for a great deal of thinking, since larger budgets add latency. The threshold to remember is 32,000 tokens, measured on the `budget_tokens` value of extended thinking, the deprecated fixed-budget mode. A request with a 40,000-token budget is over that line, and the way to run it without timing out is batch processing.